When article summaries in a weekly digest are not enough, the same conversation with Claude can produce more pages that mimic a full publication. The user asks Claude to search additional channels and to give every department a clickable section of its own, filled with full articles, deeper analysis, charts, pull quotes and context. This follow-up prompt turns the existing newsletter artifact into a complete online publication.